**Do I need to add the External Storage beta header myself on `anthropic_beta_external_storage`? And what if a value I listed stops being accepted?**

You don't need to add it. The resource in the Anthropic Terraform provider always sends `efs-2026-10-01` in the `anthropic-beta` header. Its optional `betas` list is for extra values, which go out in addition to that one and to whatever the provider's own `betas` setting contains. Editing only this list updates the resource in place, without replacing it. Should the API stop accepting one of your values, fix the list and then run:

```shell
terraform apply -refresh=false
```